**My team already works in a Google Cloud project. Can we run Claude Code with it?**

Yes. Claude Code can be used with your Google Cloud project through Claude Models on Google Cloud (Anthropic managed). That offering is the Claude API run by Anthropic, with Google Cloud handling access and billing. Claude Code is one of its four feature areas, next to Messages API features, Claude Managed Agents, and administration and compliance.

Setup steps and feature availability are covered in the Claude Code guide for this offering, at https://code.claude.com/docs/en/claude-models-on-google-cloud-anthropic-managed. Check feature availability there for the Claude Code features your team depends on.